Sidekick is Shopify's AI assistant, and Shopify deployed Claude to power it. According to Anthropic's article on retail AI transformation, Sidekick translates complex merchant requests into actionable insights. When a merchant asks a question in natural language, Claude converts that question into ShopifyQL queries, which previously required technical expertise.